**What a skill's eval score actually reflects**

A low score on a skill eval can mean the instructions are weak, or it can mean the model never found and used them. Which readings are possible depends on wiring. With the file appended to the system prompt, only the quality of the content is under test. With the file loaded as the Claude app really discovers skills, finding and using it are tested too. Neither wiring is wrong, but the runner must implement the one the user chose. `/claude-api hillclimb` confirms this choice, system-prompt append or skill-discovery path, whenever a skill or instruction file is the target.